Recurring incident patterns at Anthropic graduate from a running record into standing guidance for the agent. Engineer Sachin Malhotra described this in "Claude on call," published August 18, 2026: his team runs Claude Tag as first responder for CI/CD failures, and once a pattern has shown up often enough, they move it into the investigation skill, the markdown instructions Claude follows when it looks into an incident. The place where those patterns first accumulate is the incident log named lessons.md.